**Image pull errors and `/work` permission errors in Binder Gauntlet**

Binder Gauntlet's cluster troubleshooting table (anthropics/life-sciences) attributes `ErrImagePull` or `ImagePullBackOff` to a wrong image name or a namespace that cannot read the registry. The advice is to check the image line in `TOOLS.md` and add `imagePullSecrets` to both manifests, `gpu-job.example.yaml` for GPU steps and `workspace.example.yaml` for the volume and utility pod. Permission denied when writing under `/work`, the mounted work volume, likely means the image runs as a non-root user while the fresh volume is root-owned. Setting `securityContext.fsGroup` to the image user's group in both manifests fixes it.